A consultant setting up software for an advisory firm finds that its contact system can be searched and annotated through a connector but won't accept uploaded documents. The prospect-intake skill in Anthropic's Claude for Financial Advisors plugin has a fallback for this. Normally Claude proposes attaching three files to the prospect's CRM record: the Prospect Summary, the internal Analyst Handoff and the What-to-Expect Memo. Where the CRM's tools can't attach a file, Claude's summary to the advisor proposes a note on the contact or opportunity instead. That note names the three files and where they are saved, and it contains none of the Analyst Handoff's line items. A second limit has its own handling: where the tools can't create a contact, the summary says so and the files are handed back. Any write, the note included, waits for the advisor's yes.